# Migration note: what changes from Legacy ZDR to EFS

Both Legacy Zero Data Retention (Legacy ZDR) and Enterprise Frontier Safeguards (EFS, in beta) are ZDR, but an organization that takes up EFS gains model access and takes on new work.

**Before.** Under Legacy ZDR, model and capability access is limited. No automated safety monitoring runs, and Sealed Safety Data (encrypted prompts, responses and model reasoning) is not retained.

**After.** EFS opens Claude's most capable models to eligible organizations. Anthropic runs automated safety monitoring, and Sealed Safety Data is written to the customer's bucket.

**New responsibilities.** EFS includes two parts, and both apply:

1. Customer-owned storage, meaning a bucket that receives the Sealed Safety Data.
2. Review by the customer's team of Safety Cases, the flagged cases that monitoring finds. Anthropic Human Review is always off, so someone in-house must handle them.

**Check whether the move is needed.** If the goal is Claude Opus 5.6, look at the existing arrangement first. That model requires 30-day data retention unless the organization qualifies to use it with ZDR. EFS is one route for eligible organizations, but a Legacy ZDR customer might be able to use Claude Opus 5.6 under Legacy ZDR.

**Sequence on Claude Platform.** Look for **Enterprise Frontier Safeguards** on the Programs page of the Claude Console (platform.claude.com/settings/programs), and apply if it is absent. After Anthropic confirms eligibility, an Organization Admin accepts the terms on that page, and the team follows the EFS setup guide for its platform. Access goes only to organizations that don't process protected health information, and a company with both Legacy ZDR and a Business Associate Agreement with Anthropic uses EFS in a new organization.